**Q: We have five Terraform modules touching Claude resources. I was about to paste the full Anthropic provider declaration, version pin included, into all five. Right move?**

Repeat the source everywhere, but keep the pin in one place. Every module that uses the Anthropic Terraform provider (beta) needs this entry:

```hcl
terraform {
  required_providers {
    anthropic = {
      source = "anthropics/anthropic"
    }
  }
}
```

The `version` argument belongs in the root's entry only, so leave it out of the five modules. Don't drop the entry itself from any of them, though. When a module uses the provider without it, `terraform init` tries `hashicorp/anthropic` instead and stops. The only official address is `anthropics/anthropic`.